# Inheriting a Claude agent: an audit of "we've never seen that error"

You take over an agent on `claude-fable-5-2`, a model with preserved thinking, and the handover says it has never failed the prefix check, the Claude API's test that content before a thinking block is unchanged since Claude produced it. Silence is weak evidence. Four questions show what it is worth.

**Has the test ever gone red?** A prefix check test earns trust by failing once, on a change made deliberately through the agent's own code in a session where Claude thinks. If nobody has done that, do it first, then remove the change.

**Which sessions does it run?** A suite of plain turns misses the code that edits history. Look for sessions that compact, add tools late, change instructions, switch models, or resume.

**Could the run have failed at all?** Clean means no error and no `prefix_binding_mismatch` entry, and it covers only the blocks checked in those sessions. It tells you nothing if the sessions contained no thinking blocks, if the code discards all thinking, if the tested model lacks preserved thinking, or if the beta header `thinking-binding-controls-2026-08-01` was missing and the model might let failing blocks through.

**What does production send?** With `thinking.block_binding.prefix_mismatch_behavior` left unset, and no handler for the "bound to a different conversation" 400, failing thinking may be reaching Claude, and traffic should be watched for it. Reasoning can also be lost with no error at all. Four routes leave an entry when the beta header is sent: `"drop_block"`, a batch item, a model switch, and a move to another account. The fifth, code that never sends thinking back, leaves nothing, so open a captured request and confirm it holds `thinking` blocks.